**Why each teammate needs its own files in Claude Code**

Assigning every worker a distinct set of files is the recommended way to divide work when Claude Code workers aren't placed in separate git checkouts, known as worktrees. That situation applies to agent teams, an experimental, off-by-default feature where a lead coordinates several sessions called teammates. Direct messaging between teammates is available, and so is a common task list provided they have the Task tools, but worktree isolation is not part of agent teams.